A music teacher who also writes software wants a Mac desktop program for remote lessons, with her own layout, a choice among several cameras and microphones, and separate windows. She wonders whether any Claude plugin has guidance for that kind of build on Zoom.

The partner-built Zoom plugin for Claude, kept in the anthropics/knowledge-work-plugins GitHub repository, includes a platform skill called the macOS Video SDK Overview. Its file is `skills/video-sdk/macos/macos.md` inside the plugin directory `partner-built/zoom-plugin`.

The skill names three purposes, and her project touches each one:

- It is for building custom macOS desktop video experiences, which matches her own layout.
- It is for managing richer desktop device, windowing and render scenarios, which matches her cameras and windows.
- It is for integrating session controls with native app architectures.

She can get it by installing the plugin directory as a local Claude plugin.